**Shell values that leak into a Compose stack**

Model calls from a self-hosted Claude Managed Agents server can end up using values from your shell. That happens because Docker Compose forwards three environment variables from the terminal where you run it, and the server adopts them. Clear them in that terminal before issuing Compose commands. The three are `ANTHROPIC_BASE_URL`, `ANTHROPIC_API_KEY`, and `ANTHROPIC_AUTH_TOKEN`:

```bash
unset ANTHROPIC_BASE_URL ANTHROPIC_API_KEY ANTHROPIC_AUTH_TOKEN
```